**Where does the deletion protection flag go on a Claude Tag channel resource?**

I figured it sits in `settings` next to `enabled`. Yes or no?

**Answer:** No. `deletion_protection` is set on the Terraform resource itself, outside `settings`. Set it to `false` and run `terraform apply`:

```hcl
resource "anthropic_beta_claude_tag_slack_channel" "incidents" {
  slack = {
    workspace_id = "T01ABCD2EFG"
    channel_id   = "C0123456789"
  }

  deletion_protection = false

  settings = {
    enabled = false
  }
}
```

This is the first of the two applies needed to remove a Slack channel from Claude Tag. The example also turns Claude off, since removal is usually refused while Claude is on; skip that change under a restricted compliance configuration. The Claude Tag API is in beta and limited to Claude Enterprise organizations.